**The precondition for a `tool_reference` addition**

A `tool_addition` that uses `tool_reference` can surface only a tool that `tools[]` already declares. If the declaration includes `"defer_loading": True`, the request knows the tool, yet the model's context leaves it out until the addition arrives. This applies to mid-conversation tool changes, the Claude API beta for adding and removing tools between turns (header `inline-tools-2026-09-15` or `mid-conversation-tool-changes-2026-07-01`, not on Claude Sonnet 5). The Python message below depends on a `get_forecast` entry in `tools[]`:

```python
{"role": "system", "content": [
    {"type": "tool_addition", "tool": {"type": "tool_reference", "name": "get_forecast"}},
]}
```